**Submitting a prepared PDF request to Claude in Python**

After a PDF has been encoded and placed with its prompt in a `messages` list, one SDK call sends everything to the Claude API and returns the response. Anthropic's Claude Cookbook PDF notebook supplies the model `claude-sonnet-5-5`, sets `max_tokens` to 4096, and hands over the messages. The method that receives these arguments is `messages.create` on the Anthropic Python SDK client:

```python
from anthropic import Anthropic
client = Anthropic()
MODEL_NAME = "claude-sonnet-5-5"
response = client.messages.create(model=MODEL_NAME, max_tokens=4096, messages=messages)
```